**Q: Self-hosted Claude Managed Agents: what are the valid choices for the model backend, and what happens if I skip the setting entirely?**

Skip it and the server sends its model calls to `anthropic`, which is the default. The setting is `inference.provider` in the server's YAML settings file, and its environment variable is `CMA_INFERENCE__PROVIDER`. It accepts five values: `anthropic`, `bedrock`, `vertex`, `foundry`, and `gateway`. The last one routes calls through your own model gateway.

```yaml
inference:
  provider: foundry
```

With Docker Compose, the settings file is `compose.config.yaml`. On Kubernetes, it is the `server.config` value of the server Helm chart. Many other `inference.*` settings apply only to certain providers, so pick this one first. After you edit the file, restart your servers and check that they started.